**So findings get ranked by how much they matter before how easy they are to fix, correct?**

Correct. The audit checklist for the seo-ai-visibility skill in Anthropic's Small Business plugin scores every finding on two axes, impact and effort, and ranks by impact first. Impact has three levels. A high-impact finding blocks discovery entirely or states something false about the business. A medium-impact finding reduces how well a page performs or how accurately it is understood. A low-impact finding is a real improvement with no urgency. In the checklist's sample report, wrong hours on a Google Business Profile are rated high impact, while a missing llms.txt file is rated medium.